**I've tuned /recruiting-pipeline in Cowork until it works the way I like. Our other hiring managers still spend the first part of every debrief re-reading scorecards, though. Can they use my version?**

They can, because a customized skill in Claude Cowork can be shared with teammates. Your edited `/recruiting-pipeline`, the recruiting skill from the Human Resources plugin, carries your team's rubric, your convergence threshold for panel agreement, and the rule that the hiring decision stays with humans.

Once you share it, every hiring manager and recruiter walks into the debrief with the same brief. The panel can spend the meeting on the open questions instead of going back through the scorecards.